Raw integer counts, rather than normalized values, are what scvi-tools needs as input. To direct the model to such counts, the scvi-tools troubleshooting guide in Anthropic's bio-research plugin passes `layer="counts"` when setting up the AnnData object `adata`, after storing a counts layer:

```python
adata.layers["counts"] = adata.X.copy()
scvi.model.SCVI.setup_anndata(adata, layer="counts")
```

The guide gives this remedy for two error messages that stem from the raw-count requirement, "layer not found" and "X should contain integers".